# Design note: adopting `worktree.sparsePaths` in Claude Code

**Purpose.** A git worktree of a large repository is costly when it contains everything. Claude Code's `worktree.sparsePaths` setting relies on git sparse-checkout to write only the listed directories, together with root-level files, to disk. The gains are faster worktree startup and lower disk use. Every path in the list is relative to the repository root.

**Who benefits most.** The setting is particularly useful for subagent worktree isolation. A subagent is a parallel Claude instance spawned for a subtask, and each subagent running in a worktree receives a lightweight checkout instead of the full tree.

**Constraint: one list per session.** All worktrees in a session share the same `sparsePaths`. The list therefore has to cover what every subagent needs. If one works in `packages/api/` and a second works in `packages/web/`, both directories must appear.

**Constraint: additive merging.** Paths that everyone needs are committed to `.claude/settings.json`, and an individual's extra paths go in `.claude/settings.local.json`. The lists merge across scopes. A local file can extend the committed list but cannot remove an entry from it. A developer who also needs the web package adds only that path to `.claude/settings.local.json`:

```json
{
  "worktree": {
    "sparsePaths": [
      "packages/web"
    ]
  }
}
```

**Side effect on git configuration.** While a sparse worktree exists, git must have `extensions.worktreeConfig` enabled in the repository's shared `.git/config`. Cleanup is conditional. After the last worktree is removed, Claude Code deletes the entry only if Claude Code added it.